"We probably won't have all these stages and complicated software development processes." That prediction rests on the point that the software development lifecycle predates the AI era, and on a CEO's hypothesis that it will change. The CEO is that of Palo Alto Networks, and the speaker is Director of Engineering Gunjan Patel, whose team, according to Anthropic's Claude case study, was charting how AI will reshape development.